Four people in a 30-minute Zoom Video SDK session produce 120 billable minutes, not 30. The reason is that each attendee's time in the session is counted and the durations are added together. The unit that results is called participant-minutes, and the Zoom plugin's "Minutes Calculation for Billing" guide (anthropics/knowledge-work-plugins on GitHub) states that this is how Video SDK usage is billed.